**My plan for cutting our Claude app's latency is to trim the prompt and rerun the eval each round. I haven't said anything about the model. Does that matter?**

It does, because you may be leaving the largest levers undecided. When an eval hillclimb (repeated rounds of change and re-measure) targets latency or cost, model choice and API parameters are usually the biggest levers. The parameters in question are `effort`, `max_tokens` and caching.

State explicitly whether each one is in scope or out. Keeping the model fixed is a legitimate decision, and so is letting the loop change it, but it should be settled before round one. With a latency or cost goal in `/claude-api hillclimb`, the headline quality metric is held within noise of baseline unless you set your own latency-work quality bar.